**The app found the settings and rejected them**

A research lab's systems engineer placed Claude's settings in a root-owned file on the Linux workstations. A postdoc launches the app and gets an error about its configuration instead of the home screen.

In Claude Desktop on third-party (3P), a configuration error means the app read the configuration but can't use it. Two example causes are worth checking:

- A required key for the chosen provider is missing or invalid.
- `inferenceProvider` is set to a value the app doesn't recognize in a macOS configuration profile, in Windows policy under `HKLM`, or in the root-owned policy file on Linux.

An unrecognized value in the local configuration file or under `HKCU` behaves differently and brings up the claude.ai sign-in screen. The engineer can investigate through **Help → Troubleshooting** or, on Linux, the log at `~/.config/Claude-3p/logs/main.log`.